**Maybe the prompt is not the problem**

Extra content cannot be assumed to fix a failure that originates in the grader, in the harness or in something structural. For a Claude-powered app being tuned against an eval, the moment to ask about those three causes is when a feature has gone three rounds without moving. Piling on further material for it while that question remains unasked is known as grinding content at a wall.